Worried that an over-privileged teammate could erase file history for good, a developer at a ferry operator starts sketching a home-made guard for the Amazon S3 bucket that the company's Claude workspace writes to.

Part of that guard already exists. The bucket serves as customer-owned storage for Enterprise Frontier Safeguards (EFS), which is in beta on Claude Platform, and its bucket policy contains a statement named `NobodyHardDeletesSlabVersions`. The statement denies the action `s3:DeleteObjectVersion` under the `slab/` prefix. It applies to every person and every role, so the ferry operator's staff and Anthropic's roles are blocked alike.

Its reach stops at that prefix. The policy has no comparable statement for `media/`, `slab-manifest/`, or any other prefix, so the developer shouldn't assume that versions stored elsewhere in the bucket are shielded in the same way.